**Are the cloud platform clients equally strict in every language?**

*I assumed extra credential options fail the same way in all the Anthropic platform clients for Claude API version `2026-10-21`.*

They don't. In Python `anthropic` v2, the platform clients keep rules of their own. `AnthropicAWS`, for instance, accepts `auth_token` next to `api_key` with no error, and the key is what it sends. The plain `Anthropic` client would raise `ValueError` for that pair.

TypeScript v1 is stricter: a platform client takes only its own platform's credentials. The AWS, Bedrock and Foundry clients and `AnthropicVertex` throw an `AnthropicError` for any credential option they don't authenticate with. `AnthropicGoogleCloud` behaved that way already. The doc comment on each constructor lists the options it rejects.